**Terminal-safe output in `mcpdo`**

`mcpdo`, the experimental connection client in the MCP Inspector package, makes server-controlled text safe for the terminal. In human-readable output, which covers results, elicitation prompts and daemon errors, control characters are replaced by visible stand-ins, so ESC shows as `␛`. With `--format json` the same characters are escaped as `\uXXXX`. A server therefore can't rewrite your terminal, and the values a program parses from the JSON stay unchanged.